Nadia administers a Model Context Protocol (MCP) server for an engineering team. She wants her logs to show which app sent each request, and she is tempted to unlock extra operations for the company's own app by its name.

The `_meta` (metadata) key `"io.modelcontextprotocol/clientInfo"` serves the first goal only. In MCP 2026-07-28, clients SHOULD send it on every request unless specifically configured not to. Its value is an `Implementation` object, which requires `name` and `version`:

```json
"io.modelcontextprotocol/clientInfo": {
  "name": "ExampleClient",
  "version": "1.0.0"
}
```

The client reports this about itself, and the protocol does not verify it. It is intended for display, logging and debugging. Servers SHOULD NOT change their behavior because of it and SHOULD NOT rely on it for security decisions. Nadia writes the name and version to her logs and drops the unlocking idea.